# Three places where work happens in a Claude for Foundation Models app

An app that uses Claude for Foundation Models, the beta Swift package that plugs Claude into Apple's Foundation Models framework on iOS 27, macOS 27, visionOS 27 and watchOS 27, can spread its work across three locations.

**The device.** Client-side tools execute here. A Swift type that conforms to Apple's `Tool` protocol goes into the session's `tools:` array exactly as the framework defines it, and the framework runs it locally whenever Claude calls it:

```swift
let session = LanguageModelSession(model: model, tools: [FindRestaurantsTool()])
```

Pictures enter here too. The app supplies image content through the framework's standard session API, and the package translates it into the image format of the Claude API. The framework's vision capability is declared for those models whose capabilities include image input.

**Your back end.** This location exists when the app authenticates with `.proxied(headers:)`. A relay listening at the `baseURL` passed to `ClaudeLanguageModel` accepts standard Messages API requests. It can check the caller using the `headers` that accompany every request, then sets `Authorization: Bearer <credential>` and passes the request on to `https://api.anthropic.com`. The credential is either a Workload Identity Federation access token or a Developer API key, and it stays on the server, so the app carries no key.

**Anthropic's infrastructure.** Server tools run here and finish within one round trip, leaving the framework nothing to invoke on the device. There are three: `.webSearch`, `.webFetch` and `.codeExecution`, listed in the `serverTools:` array of `ClaudeLanguageModel`. Web search and web fetch each take two optional settings, `maxUses` and a `domains` filter written as `.allowing([...])` or `.blocking([...])`.

The package targets an API introduced in the OS 27 betas, and its APIs might change during the beta.